**Value format for `forceLoginOrgUUID`**

`forceLoginOrgUUID`, the Claude Desktop managed-profile key that limits standard sign-in to chosen Claude organizations, accepts one organization ID or several. A single ID is entered bare, with no braces and no quotation marks around it. Several IDs are written as a JSON array and entered as one string:

```
["ID-1","ID-2"]
```

Here `ID-1` and `ID-2` stand for the organizations' IDs.